An engineer supporting a regional logistics company had finished reviewing its Griffin31 recommendations and picked four to fix. His concern was pacing. He didn't want a batch of changes landing in the customer's settings all at once without his say on each.

The `remediate` skill in the Griffin31 plugin for Claude fits that concern. Its description reads: "Remediate Griffin31 recommendations in the customer's Microsoft admin portals, one approved change at a time." Changes go in individually, and each is an approved change. The work takes place in the customer's Microsoft admin portals.

The listing also says when the skill applies: "Use when the engineer asks to fix, apply or remediate one or more recommendation keys." He would ask Claude to fix, apply or remediate the recommendations by their keys. A single key qualifies, and so does a request naming all four.